**Getting Claude Desktop 3P telemetry into a SIEM with its own ingestion format**

When a SIEM or logging platform takes only its own HTTP ingestion format, telemetry from Claude Desktop on third-party (3P) reaches it through an intermediary. An OpenTelemetry Collector sits in between, accepting the app's data and passing it on to the platform. The `otlpEndpoint` key then holds the address of that collector. Whatever receives the export directly needs the OpenTelemetry protocol (OTLP) over HTTP with protobuf and JSON encodings alike, and a default OpenTelemetry Collector meets that requirement.